Choosing among ZAK, OBF and JWT tokens for a meeting bot is handled in `references/bot-authentication.md`, and generating the SDK JWT in `references/authorization.md`. Managing breakout rooms programmatically, controlling AI Companion in meetings, using webinar features and joining multiple meetings or instances each have a file too. For failures there are `references/signature-playbook.md`, `references/triage-intake.md` and `references/troubleshooting.md`. All of these Zoom Meeting SDK feature references are linked from the Zoom plugin's `build-zoom-meeting-sdk-app` skill.